# Design note: one MCP SDK serving both task flows

**Problem.** An SDK for the Model Context Protocol (MCP) must talk to peers that use the experimental tasks feature of the `2025-11-25` release and to peers that use the Tasks extension, `io.modelcontextprotocol/tasks`. SEP-2663 (created 2026-04-27, Final status) states that the experimental feature and the extension are not compatible on the wire, so messages from one flow cannot be assumed valid in the other.

**Approach.** The proposal describes a shim, meaning a compatibility layer, at the SDK level. The SDK implements the experimental flow and the extension flow side by side and chooses between them using two inputs: the protocol version that was negotiated and the client capability that the peer declared.

**Why dispatch matters.** The `task` parameter on `CallToolRequest` shows how the same field gets opposite treatment. When the version is `2025-11-25` and the client declared legacy `tasks.*`, that parameter is the client's per-request opt-in to task augmentation. The legacy branch then serves `tasks/result`, `tasks/get`, `tasks/cancel` and, where supported, `tasks/list`, and the extension does not apply. When the version is `2026-06-30` and the client declared `io.modelcontextprotocol/tasks`, the parameter no longer exists. A server in that branch MUST ignore it as an unknown field and may not use it as a signal to create a task.

**Consequence.** The presence of `task` in a request cannot select the flow. The shim looks at version and capability first, then interprets the request under the rules of the chosen branch. SEP-2663 does not reflect changes made after finalization, so the current MCP specification is authoritative.